Asking a person for approval before a browser tool executes is the job of a hook supplied to the toolset alongside its URL policy. None of the tools enabled by the example driver in the Browser Toolset Quickstart (anthropics/claude-quickstarts) require such a check. For drivers that do want one, the Anthropic SDK's browser toolset accepts the hook through its `confirm` option.